**One question to put to the customer before removing a link**

"Do you want to move to another organization?" comes first when a customer's profile turns out to be connected elsewhere in the Claude Platform OAuth linked billing beta, since unlinking halts billing for that customer. The conflict may only reflect a sign-in that can't approve for the linked organization. A yes means moving the customer. A no means the connection remains, and any approval still required comes from someone with the Admin or Billing role there, using the same profile. The trigger is `user_profile_already_linked` starting `This user profile already has an active connection`.